A group role you removed, a host you disallowed, a credential you swapped out, or sandbox network access you cut off with the egress gateway can all revert when self-hosted Claude Managed Agents goes back to its previous release. An outdated `auth.issuers` list of sign-in issuers returns too. Copying the current configuration wholesale isn't the fix, since the old server won't start on settings introduced by a later release. Instead, make each of those changes again by hand in the configuration files that the old server had before the upgrade.